**Q: Does the Wonder plugin give Claude tools for individual elements, like finding, copying or removing them? I think it does, but I want to confirm.**

It does. Wonder, the Claude marketplace plugin for designing on a canvas where every design is real code, lists six tools for working with elements. Three are named for locating or reading elements: `find_elements`, `get_element_code` and `get_element_tree`. The other three are named for changing them: `duplicate_elements`, `rename_elements` and `delete_elements`. For the cases you mention, the matching names are `find_elements` for finding, `duplicate_elements` for copying and `delete_elements` for removing. Wonder's listing shows these tools by name and does not spell out their arguments.